**`grant_refused`, `invalid_grant` and `invalid_scope` in grant tests**

`grant_refused` is the log `cause` expected in two refusal tests for workload authorization grants (beta) in self-hosted Claude Managed Agents. One session uses an agent unknown to the authorization server, with the same MCP entry and vault; its `answer` must be `invalid_grant`. Another uses the allowed agent and a test vault whose credential adds only an existing scope the agent can't have; its `answer` must be `invalid_scope`. Find both by session ID in your servers' logs. Without that result, the scope test passes only if the administrator confirms issuing the token without that scope.